**An accepted message that the agent hasn't read yet**

A message can be accepted by the API and then sit waiting. With async tools in Claude Managed Agents (beta), this happens when acceptance came just before the session reached its cap, and the wait lasts at least until the budget is raised or removed. Sending another message to the primary thread at that point returns a 400 error. Meanwhile, any new call that a script attempts fails without producing an event. These are the effects of the budget stop.